**Choosing between the two developer roles in the Claude Console**

Downloading files and viewing session traces are the two permissions that separate the Claude Console's developer roles. If a teammate needs either one, the role to assign is Developer, because Limited Developer lists neither. If the teammate only needs the shared permissions, such as managing API keys, webhook endpoints, vaults, and credentials, Limited Developer already covers them.